**I work on mice and my labmate works on flies. I think I need GRCm39 and she needs BDGP6 for the nf-core pipelines. Have I got that right?**

Yes. The nextflow-development skill, part of the bio-research plugin in Anthropic's knowledge-work-plugins repository, lists GRCm39 as the common reference genome for mouse and BDGP6 as the one for fly. Its list of common genomes has five entries in all. The other three are GRCh38 for human, GRCh37 as a legacy option, and R64-1-1 for yeast. The chosen name goes to the `--genome` flag when the nf-core pipeline runs, and the skill has Claude confirm the choice with you first.